# Troubleshooting: Claude still requests the old OAuth scopes after a metadata change

**Symptom.** You edited `scopes_supported` for an MCP server used as a Claude connector, but re-authorization prompts still ask for the previous scopes.

**Why metadata matters here.** If the server's `403` challenge has `error="insufficient_scope"` and no `scope` parameter, Claude still treats it as step-up (a request to re-authorize for more scope) and falls back to normal scope selection. That order is the discovery-time `WWW-Authenticate` scope, then `scopes_supported` in the protected resource metadata, then `scopes_supported` in the authorization server metadata. Check that the value you changed isn't outranked by an earlier one in that order.

**Likely cause: the discovery cache.** Claude keeps a global cache, keyed by URL, of the protected resource metadata and the authorization-server metadata it points to. The staleness window is about five minutes by default. Allow that long after changing `scopes_supported` or any other discovery field.

**If you changed a different environment.** Each server URL has its own cache entry, so staging and production are cached independently. All Claude users on one URL share that URL's single entry, which also means there is no per-user expiry to wait out.

**If five minutes have passed.** Refresh is lazy. The new value is picked up by the first authorization that successfully re-runs discovery after the window ends, and from there it reaches everyone.

**If the change still hasn't arrived.** Confirm that the discovery endpoints are reachable. When a refresh fails, Claude serves the stale entry and tries again on a later request. Existing connections don't break immediately in that case, but the change is delayed.